Priya works late at an accounting office in Pune and already keeps Claude open all day for drafting and planning. Around eight in the evening she wonders whether she could get dinner delivered without leaving the chat for a separate app.

The Claude marketplace has a listing for Zomato, described there as a fast and easy online food ordering and delivery service. What connects it to Claude is the Zomato MCP server, the component that supplies Claude with Zomato's ordering tools. In the listing's words, the server "brings India's largest food ordering experience directly into Claude." That claim of size is the listing's own.

To use it, Priya opens the Zomato page at claude.com/marketplace/plugins/zomato and selects "Add to Claude," which opens in a new tab.